**I'm new to Claude Code and copied a status line script I like. Where do I put it so it shows up at the bottom?**

Three steps get it running. First, save the script to a file such as `~/.claude/statusline.sh`, or use a `.py` or `.js` name for Python or Node.js. Second, make the file executable:

```bash
chmod +x ~/.claude/statusline.sh
```

Third, add its path to your Claude Code settings. In your user settings (`~/.claude/settings.json`) or project settings, create a `statusLine` field with `type` set to `"command"` and `command` pointing at the script:

```json
{
  "statusLine": {
    "type": "command",
    "command": "~/.claude/statusline.sh"
  }
}
```

Claude Code then runs the script, sends it session JSON on stdin, and displays what it prints.